A desktop support engineer pushed a full Claude Code policy file to every enrolled laptop through MDM, the company's device management system. The file is on disk, no error appears, and yet its rules have no effect. Months earlier, a colleague had set one policy key in the admin console and forgotten about it.

Precedence between managed sources, the channels that deliver admin-owned settings, explains this. By default Claude Code uses only the first managed source that delivers a policy key, and it checks the admin console first. If the console sets even one policy key, Claude Code ignores the MDM copy without a warning. The exception is the keys that Claude Code reads from every source.

For the MDM file to be the source that Claude Code uses under this default, the admin console has to deliver no policy key.